Two custom Agent Skills in the same Claude Platform workspace may carry an identical label, because uniqueness is not required for it. That label can be as long as 255 characters when supplied at creation. Supplying it is also optional: without one, the label is derived from the `name` declared in `SKILL.md`, the file every Skill bundle contains. The field in question is `display_name`.